A generic query builder for a sports league's chat explorer lets operators combine any sort, date range, project and paging direction. Several of those combinations are invalid for company-wide claude.ai listings, and the form should block them.

Organization-wide Compliance API chat queries, those without `user_ids[]` in a Claude Enterprise organization, follow four rules. Backward pagination with `before_id` is not supported. The `project_ids[]` filter is not available. Time bounds must match the sort key: `created_at.*` pairs with the default `order_by=created_at`, and `updated_at.*` pairs with `order_by=updated_at`. Cursors are opaque and tied to the sort key, so an `after_id` issued under one `order_by` value gets a 400 error under the other.

The builder should therefore discard its stored cursor whenever the operator changes the sort, and swap the date fields to match.